# Version reference: Claude in Chrome with Claude Desktop on 3P

Claude in Chrome is the Anthropic extension through which Claude works in a user's Google Chrome or Microsoft Edge. Its behavior in Claude Desktop on third-party (3P) varies by app release. The table covers a task that runs in **Skip all approvals**.

| Claude Desktop version | Does Claude ask before using a site? |
| --- | --- |
| 20.3155 | Yes, unless the user turns on **Skip all approvals in Chrome**. |
| 20.10192.0 to 20.12914.0, with `autoModeEnabled` set to `true` and a task model that supports Auto mode | No, for most sites. |
| 20.10192.0 to 20.12914.0, with either condition unmet | Yes until February 16, 2027. After that date, no for most sites. |
| 20.24353.0 or later | No, for most sites. |

February 16, 2027 is the date on which Claude Code's built-in safety check ends for all organizations. In the middle range, both conditions must hold together: `autoModeEnabled` alone is not enough when the task's model lacks Auto mode support.

A "no" in the table never covers high-risk or blocked sites. Claude asks before every action on a site that Anthropic rates as high-risk, whatever the mode, and a site blocked by the admin stays unavailable.

Release 20.24353.0 also changes how the extension is kept off. In that release and later ones, the **Allow local MCP servers** switch, found on the **Connectors** page under **Desktop 3P**, has no effect on Claude in Chrome. An admin who depends on that switch to hold the extension back needs to turn off **Enable for your team**, on the **Claude in Chrome** page in **Organization settings** on claude.ai, before the devices update.